**Q: My vector search and my BM25 search both return a score per chunk, so I'm planning to add the two numbers and sort. That should be fine, right?**

That won't work, because the two scores can't simply be combined directly. Vector (semantic) search and BM25 (keyword) search each use a different scoring mechanism. In an example from Claude Academy's "Claude with Amazon Bedrock" course, the rank-1 result from `VectorIndex` scores 0.234 and the rank-1 result from `BM25Index` scores 0.184, and those numbers come from separate scoring methods.

For its hybrid RAG (retrieval-augmented generation) pipeline, the course merges results with Reciprocal Rank Fusion (RRF) instead. RRF works from each chunk's rank in every result list, not from the raw scores that the individual searches produced.